**Q: My team keeps project files on a network share, and approving every read in Claude Code is getting old. Is there a proper way to work from a share without those prompts?**

Yes: give the share a local path before Claude reads from it. The prompt is tied to network paths, such as UNC paths on Windows or `/net` automount paths on macOS and Linux.

On Windows, map the share to a drive letter, then pass that drive with `--add-dir` when you launch Claude Code. For a share mapped to `Z:`, run this in PowerShell:

```powershell
claude --add-dir Z:\
```

On macOS and Linux, mount the share somewhere local, for example in a directory under `/mnt` or `/Volumes`, and have Claude read the files from that location.